Tomás builds an MCP tool that looks up a recipe file for a restaurant kitchen. He wants the tool's answer to contain the whole file, together with its address, rather than a loose string copied out of it.

`EmbeddedResource`, from the Model Context Protocol (MCP) schema version 2026-07-28, holds the contents of a resource embedded into a prompt or a tool call result. It requires `type: "resource"` and a `resource` field. That field is either `TextResourceContents` (a `uri` plus `text`) or `BlobResourceContents` (a `uri` plus a base64 `blob`). Both `annotations` and `_meta` are optional.

```json
{
  "type": "resource",
  "resource": {
    "uri": "file:///recipes/soup.txt",
    "mimeType": "text/plain",
    "text": "Simmer for twenty minutes."
  }
}
```

Tomás cannot dictate how it appears: the client decides how best to render embedded resources for the LLM, the user, or both.